`_trigger_background_update`, a method of the Claude Cookbook's Python `InstantCompactingChatSession`, launches the thread that refreshes session memory, the conversation summary used for instant compaction. It permits one update at a time and returns without action if the existing thread is alive. Otherwise it copies the messages, notes the copy's length and the current token count, and starts a daemon thread.

```python
def _trigger_background_update(self):
    if self._update_thread is not None and self._update_thread.is_alive():
        return
    messages_snapshot = self.messages.copy()
    snapshot_index = len(messages_snapshot)
    current_tokens = self.current_context_window_tokens
    self._update_thread = threading.Thread(
        target=self._background_memory_update,
        args=(messages_snapshot, snapshot_index, current_tokens),
        daemon=True,
    )
    self._update_thread.start()
```